**`workspace_id`, `workspaceId`, `WorkspaceID`: one option, several spellings**

`workspace_id` and its partner `project` set the workspace and project explicitly on the beta SDK client for Claude Models on Google Cloud (Anthropic managed).

| Language | Project | Workspace |
| --- | --- | --- |
| Python, Ruby | `project` | `workspace_id` |
| TypeScript, PHP | `project` | `workspaceId` |
| Go | `Project` | `WorkspaceID` |
| Java | `.project()` | `.workspaceId()` |
| Rust | `.project()` | `.workspace_id()` |
| C# | `GoogleCloudClientOptions.Project` | `GoogleCloudClientOptions.WorkspaceId` |